**Confidence markers in the law-student plugin**

The law-student plugin in Anthropic's claude-for-legal GitHub repository is a study tool for law students from 1L through bar prep. Its content-generating skills, the commands that produce material such as rule statements and flashcards, signal how sure they are by placing bracketed markers inline in the text.

A rule statement or card that carries no marker is one the skill is confident in. The plugin's README still gives unmarked text less weight than a flag. Its instruction is to "trust the flags more than the absence of flags," and it adds that exam prep demands source-checking even for unflagged rules.

Two markers express different degrees of doubt. The first, `[VERIFY: claim — check source]`, labels a statement presented as likely correct. Before relying on it, the student should confirm it against their outline, casebook, prep course or the primary source. Five skills use it liberally: bar-prep-questions, case-brief, flashcards, legal-writing and irac-practice.

The second, `[UNCERTAIN: specific reason]`, is a stronger warning, because the skill is not confident on that particular call. Typical reasons are a minority rule, a debatable issue-spot or a jurisdiction the skill does not know well. Here the student is expected to make their own judgment and check the source.

A similarly worded marker belongs to one skill. The exam-forecast skill, which analyzes past exams from the same professor and forecasts the upcoming one, writes `[UNCERTAIN — framing]`. That label addresses how the forecast should be read: it is a weighting for study time, not a prediction.